The type of problem decides where a report to Anthropic goes. A jailbreak, a prompt injection, or a harmful output from Claude is a model safety issue, so it goes to HackerOne, under the Model Safety Disclosure Program, which pays no monetary rewards. A security vulnerability takes the other path: the researcher reviews Anthropic's Responsible Disclosure Policy and its instructions for submitting a report.